Gumloop is an AI agent platform that appears on the Claude Marketplace under the label "Powered by Claude." Its listing sums up the product in one line: "Build, share, optimize and control AI agents across your company." According to that listing, people at a company use the platform to automate their work with agents, and teams can pick Claude as the model behind those agents.